**Model graders**

A model grader is an AI model used to assess the output of a prompt under evaluation, by way of an additional API call. This approach is very flexible. Claude Academy's course on Claude with Google Cloud's Vertex AI lists five things that model graders are useful for assessing: response quality, quality of instruction following, completeness, helpfulness and safety. Among code, model and human graders, model graders are often the easiest to implement.